**The Will install section in `/plugin`**

**Will install** is a section of the plugin details pane in Claude Code. To reach it, run `/plugin` in a Claude Code session and select a plugin. It lists the plugin's commands, agents, skills, hooks, and MCP and LSP servers. The list has a limit: for hooks, which are shell commands that run at points in Claude Code's lifecycle, it shows that a hook exists but not what that hook runs.